**Making a parameterized URI explain itself in MCP**

A bare pattern such as `weather://forecast/{city}/{date}` does not state a readable label, a purpose or the format it returns. A Model Context Protocol (MCP) server can attach those details next to the pattern:

```json
{
  "uriTemplate": "weather://forecast/{city}/{date}",
  "name": "weather-forecast",
  "title": "Weather Forecast",
  "description": "Get weather forecast for any city and date",
  "mimeType": "application/json"
}
```

Here `title`, `description` and `mimeType` (the expected MIME type) let the pattern be discovered and document itself. They are examples of the optional metadata that an MCP resource template can carry.